**Q: I've run multi-agent setups for a while, and my sense is that restructuring mostly fails when one agent's findings never reach the next. Does the single-agent-loop-kit see it that way?**

Yes. Anthropic's kit says every change in its plan alters how agents hand work to each other, and that the usual failure is a dropped handoff: the second agent never gets what the first one found. It also notes a limit on detection. The eval catches a dropped handoff only on a chain, meaning a set of agents that run together, for which it has a task. So the skill's baseline step checks, before any change is made, that every chain production uses has a task.